Error 105035 in the Zoom Windows Meeting SDK is caused by re-signing protected SDK files. The Zoom plugin's deployment guide gives the fix as leaving eight files out of code signing:

```
CptControl.exe
CptHost.exe
CptInstall.exe
CptService.exe
CptShare.dll
zzhost.dll
zzplugin.dll
aomhost64.exe
```

These files cannot be re-signed or have new digital signatures added, so a build or deployment process that signs code has to skip them.